To tell claude-opus-5-6 that it has 64,000 tokens for a whole agentic loop, a Python SDK caller does two things: nests the token figure in `output_config`, and lists the beta header in `betas` on a `client.beta.messages.stream` call.

```python
client = anthropic.Anthropic()

with client.beta.messages.stream(
    model="claude-opus-5-6",
    max_tokens=128000,
    output_config={
        "effort": "high",
        "task_budget": {"type": "tokens", "total": 64000},
    },
    messages=[
        {"role": "user", "content": "Audit this repo for security issues."}
    ],
    betas=["task-budgets-2026-03-13"],
) as stream:
    response = stream.get_final_message()
```

The nested `task_budget` object turns on task budgets, a beta feature of the Claude API.